**Finding the MCP filesystem group on Discord**

A developer interested in scoped listing, server-side search, write operations or typed errors for Model Context Protocol (MCP) Resources may want to locate the group responsible for those topics. They are in the scope of the MCP Filesystems Working Group, which has its own channel on Discord. The name of that channel is `#filesystems-wg`.